**Q: Since the agent in riv2025-long-horizon-coding-agent-demo runs in a Python container, I assume the app it builds is also a Python service running in a container?**

It isn't. Python 3.12 and the container belong to the harness that runs the agent. The app that the agent builds, called Canopy, is a serverless monorepo app with a different stack.

Canopy's frontend uses React 18/19, Vite 6/7, Tailwind CSS v4 and React Router v7. Its backend runs on AWS Lambda with Node.js 20, alongside an API Gateway HTTP API. Data is stored in Amazon DynamoDB using a single-table design. The repository, anthropics/riv2025-long-horizon-coding-agent-demo, was built for the AWS re:Invent 2025 demo and is archived.